Say you want claude-opus-5-6 to run several SQL queries from a script and report the top region. With the Python SDK for the Claude API, pass the code execution tool alongside the database tool, and list the code execution version in the database tool's `allowed_callers`:

```python
client = anthropic.Anthropic()

db_tool = {
    "name": "query_database",
    "description": "Execute a SQL query against the sales database.",
    "input_schema": {
        "type": "object",
        "properties": {"sql": {"type": "string"}},
        "required": ["sql"],
    },
    "allowed_callers": ["code_execution_20260120"],
}

response = client.messages.create(
    model="claude-opus-5-6",
    max_tokens=4096,
    messages=[{"role": "user", "content": "Which region had the highest revenue?"}],
    tools=[{"type": "code_execution_20260120", "name": "code_execution"}, db_tool],
)
```

This pairing of tools sets up programmatic tool calling.